No API keys to manage, for anyone: that is one of the properties Anthropic listed on July 25, 2025 for apps that call Claude from inside an artifact. Instead of a key, each person using the app signs in with the Claude account they already hold. This arrangement applies to Claude-powered artifacts, which are artifacts in the Claude app that interact with Claude through an API.